Anthropic does not control which tools plugin developers make available. It also cannot verify that those tools will work as intended, or that they won't change. For these reasons, users are told to use only plugins that come from developers they trust. This caution appears on claude.com in the marketplace listing for the Booking.com plugin, which finds hotels, homes and other stays in Claude.